Tool result clearing (`clear_tool_uses_20250919`) is a strategy of the Claude API's beta context editing feature. Once it activates, the API automatically works through tool results in chronological order, clearing the oldest ones first. A cleared result doesn't vanish without trace: the API puts placeholder text in its place, which indicates to Claude that the result was removed.